A film festival's scheduling assistant had two helpers, one for venues and one for guest travel. To add a third for catering, the developer sent a list naming only the newcomer, and the first two vanished.

Claude Managed Agents (beta, using the `managed-agents-2026-04-01` header) merges a `multiagent` update when the stored block and the update are both `multiagent_20261001`, but two things still replace what is stored. The first is a `predefined_agents` list, found under `subagents` or `workflows`: a list that is sent overwrites the stored list, so the festival's update must name all three helpers. The second is a setting sent with a new `type`. Its omitted fields take their defaults instead of keeping old values, as in this Python update:

```python
client.beta.agents.update(
    agent.id,
    multiagent={"type": "multiagent_20261001", "workflows": {"type": "disabled"}},
)
```